Fixing the shape of a reply on Claude Sonnet 5.6 is a job for structured outputs, with schema keywords and response handling updated to match. A classifier can use tools with enum fields instead. Both approaches replace assistant prefill, a technique that code from Claude Haiku 4.5, Claude Sonnet 4 or Claude Sonnet 4.5 may still contain, in which the request ends on an assistant turn that you wrote. Claude Sonnet 5.6 answers such a request with a 400 error: `This model does not support assistant message prefill. The conversation must end with a user message.`